**Ways an authorization server's published details can fall short**

A redirect, an issuer value that isn't exact, a list of grant types without JWT bearer, a token endpoint that carries a query or isn't `https`: each breaks a requirement for accepting workload authorization grants from a self-hosted Claude Managed Agents deployment. So does a privately addressed token endpoint whose host differs from the issuer URL's. The fields to review are `issuer`, `grant_types_supported`, and `token_endpoint`, all in the server's RFC 8414 or OpenID Connect metadata.